A settings viewer for a hotel chain's IT staff shows how Claude is configured across Slack, with a "load more" button and a toggle between stored and inherited values. Testers found that flipping the toggle and then pressing "load more" produces a `400` error.

The viewer reads from the Claude Tag API, a beta open only to Claude Enterprise organizations. While paging through one of its lists, only the cursor changes: the `next_page` value from one response goes into `page` on the next request, and the other query parameters must stay as they were. The toggle maps to `include_inherited`, which selects stored or inherited values, and changing it mid-paging returns `400`.

When the toggle flips, the viewer should discard the saved cursor and request the list from the start with the new `include_inherited` value, then hold that value for every later page.